**Two routes to a shorter writing time**

Time spent generating a Claude API response can be attacked with or without extra spending. The route that adds no cost is to have the model write fewer output tokens, either by giving the prompt an output shape or by lowering the effort level. The paid route works on the same part of the wait and is fast mode, the `speed` request field. Neither route is excused from the eval. Time both on the real workload, charge fast mode's price against the cost limit, and present the free changes' standalone result next to it.